**I called delete on Claude API External Storage that was `draining` and got a 400. An error means nothing happened, so I can ignore it, can't I?**

Don't assume that. External Storage is a bucket registered from the organization's own cloud account, and when it is `draining`, a 400 from the beta Delete External Storage endpoint can mean that your delete started a removal that can't be undone. To find out, get the storage and read `status.removal_started`:

```
GET /v1/organizations/external_storage/{external_storage_id}
```

If `status.removal_started` is true, the removal has begun, and you finish it by deleting the storage again later:

```
DELETE /v1/organizations/external_storage/{external_storage_id}
```